# How Claude Code resolves a session ID

Claude Code saves each session as a transcript, and `claude --resume <session-id>` reopens a session by finding the transcript that matches the given ID. The search begins in the current project and then extends to every other project on the machine. Versions before v2.1.223 searched less widely: they stopped at the current project directory and its git worktrees, so on those versions the command has to be run from the directory in which the session last worked.

A search that matches no saved transcript ends with this message and exit code 1:

```text
No conversation found with session ID: <session-id>
```

A mistyped ID is one common explanation, but a correct ID can produce the message too.

Transcripts do not last indefinitely. Claude Code deletes them once the retention period passes, which is 30 days by default. An ID written down two months ago may therefore point to a transcript that has since been removed.

Duplicates trigger the message as well. Suppose a user copies a project directory under `~/.claude/projects`, so that two transcripts now carry one session ID. Claude Code does not pick one of the copies arbitrarily. It reports `No conversation found with session ID`, the same text it shows when no transcript exists at all.